# Decision guide: which `sources` attribute holds the identifier you need

This guide covers `anthropic_beta_claude_tag_slack_channel`, the resource in the public beta Anthropic Terraform provider for a Slack channel set up for Claude Tag. The resource's `sources` block is read-only. It reports the settings level behind values such as `enabled`, `environment_id` and `guest_policy`, and several of those levels carry an identifier.

**If the level is `slack_parent_channel`,** read `slack_channel_id`. At `sources.enabled.slack_parent_channel` and `sources.environment_id.slack_parent_channel`, this read-only String is the parent channel's identifier, and it starts with `slch_`.

**If the level is `slack_grid_channel`,** go one object deeper. Under `sources.enabled`, `sources.environment_id` and `sources.guest_policy`, this level has a read-only nested attribute, `slack`, documented as "Slack's own identifiers for the channel under that other workspace."

**If you want the channel from that `slack` object,** read `channel_id`. It is a read-only String with Slack's identifier for the channel, starting with `C` or `G`, such as `C0456EFGH`.

**If you want its workspace,** read `workspace_id`. This read-only String is Slack's identifier for the workspace the channel is in. It starts with `T`, such as `T0123ABCD`.

**If you hold a value and need to know its kind,** check the prefix:

- `slch_` marks a `slack_channel_id`, used at the channel and parent channel levels.
- `slws_` marks a `slack_workspace_id`, used at the workspace level.
- `C` or `G` marks Slack's own `channel_id`, found inside `slack_grid_channel.slack`.
- `T` marks Slack's own `workspace_id`, found in that same object.